**`claude-fable-5-1` and `claude-opus-5-5` as fallback targets**

`claude-fable-5-1` is a permitted fallback model for Claude Fable 5.2, and `claude-opus-5-5` is one for Claude Opus 5.6. A permitted fallback model is one that may be named in a Claude API `fallbacks` list or used for a retry that redeems fallback credit. In both cases the ID is a third option: Claude Fable 5.2 and Claude Opus 5.6 also permit `claude-opus-5` and `claude-opus-4-8`.